On the morning after a cluster upgrade, a factory's maintenance-log assistant stops reaching Claude. Nothing in the application changed, yet every call from the on-premise Kubernetes pods ends in a `401` `authentication_error`.

The pods use Workload Identity Federation (WIF), exchanging cluster-signed service account tokens for Anthropic access tokens. The most common Kubernetes-side cause of a failed exchange is a JWKS key mismatch. The JWKS is the key set that Anthropic uses to validate token signatures. This team's federation issuer uses `inline` mode, where the keys were pasted in by hand, so the team must update them whenever the cluster rotates its signing key. Rotation is rare and typically happens only during upgrades.

The fix is to refetch the keys from inside the cluster:

```bash
kubectl get --raw /openid/v1/jwks
```

Then update the federation issuer with the contents of the returned `keys` array, leaving out the surrounding `{"keys": [...]}` wrapper.